A startup cost before Claude can begin thinking, code execution sitting beside credentials, and a run that ends when its container dies are three problems with one cause, according to Anthropic's Applied AI team. The team observes that an agent harness, the loop and machinery that drives the model, often shares a container with the filesystem the agent works on. That shared-container design is behind several of the hurdles teams meet when putting agents into production.